**How to Fit the Claude for Small Business Plugin to Your Company**

Claude for Small Business is a marketplace plugin of pre-built workflows, and several of its parts exist to adapt it to one particular business.

1. **Get onboarded.** After installing the plugin, run the command below, or tell Claude "set me up." Claude learns your business and helps you connect your tools.

```
/smb-onboard
```

2. **Set your brand.** The `brand-style` skill records your brand look and output preferences and updates them later when they change. One way to supply the brand is to paste a link to your website. From then on, every page and document the plugin produces follows those preferences automatically.

3. **Link a tool that has no official connector.** A connector is what lets Claude work with an outside service. If a tool you rely on lacks one, use `build-connector`. The skill works out what the system is and looks in the Claude connector directory first, in case a connector already exists. When it finds none, it links the tool through Zapier.

4. **Package a repeated chore.** Pick a task you keep doing by hand, such as something you do every week, and hand it to `build-agent`. You can perform the task once while Claude watches, or describe it. The result is a named, reusable skill, which you can trigger by its name or put on a schedule.